**Worked example: clearing out demo projects with the Claude Compliance API**

After a training week, a Claude Enterprise organization has dozens of throwaway claude.ai projects, with their chats and files. An engineer is asked to remove them programmatically.

**Step 1: rule out the toggle.** A colleague suggests turning the Compliance API off during the cleanup to keep the Activity Feed, the organization-wide event log, tidy. The engineer declines. Events already in the feed would stay, since disabling deletes none of them. Meanwhile, all new activity in the off window would go unrecorded and couldn't be recovered, with recording resuming only when the Compliance API came back on.

**Step 2: look before removing.** The engineer has a Compliance Access Key, the key type that primary owners and organization owners create in claude.ai. It carries the scope `read:compliance_user_data`, which retrieves claude.ai chats, files, and projects, so she can confirm which ones are demos. The same scope has a second use that this job doesn't need: listing the sessions users run in Claude apps and agents such as Cowork and Claude Code, and retrieving their transcripts.

**Step 3: attempt the deletion.** The call returns a 403. A request beyond a key's scopes gets a message that begins `Missing required scopes.`, lists what the key holds after `Got:`, and, on the delete endpoints, lists the requirement after `Needed:`.

**Step 4: use the right scope.** Removing chats, files, and projects takes `delete:compliance_user_data`, a scope separate from the read one. An owner creates a Compliance Access Key that includes it, and the engineer deletes the items she identified in step 2.